While debugging an inventory agent, an engineer sees several blocks in one Claude API response and cannot tell which ones Claude issued itself and which ones came from a script that Claude wrote. He has been guessing from their position in the message.

Programmatic Tool Calling (PTC), the feature in which Claude writes code that calls tools within the Code Execution environment, answers this through the caller of each block. The November 2025 Claude Cookbook example, a Python notebook using `claude-sonnet-4-6`, displayed two values in its visualized output. The Server Tool Use block holding Claude's code had the ID `srvtoolu_015GTpFmCbd2JPAQLAioB4Qb` and the caller "direct". The Tool Use blocks that this code triggered had IDs beginning with `toolu_` and the caller "code execution environment". The engineer can check the caller, along with the `srvtoolu_` or `toolu_` prefix, to separate the script from the calls it made.